**Placing managed and local settings on a Linux machine**

An administrator who needs to deliver managed settings to Claude Desktop on third-party (3P) on Linux writes them as JSON values into `/etc/claude-desktop/managed-settings.json`. A user's own, locally saved configurations are found at a different path under the home directory: `~/.config/Claude-3p/configLibrary/`. Linux has just this one managed path, whereas macOS and Windows each have separate machine and user managed locations.